The Data Access audit log type applies to a route of the `claude.googleapis.com` service unless that route is designated otherwise. On Claude Models on Google Cloud (Anthropic managed), this default covers the Messages, message batches, models, files and skills routes. Admin Activity is the service's second audit log type. Data Access logs have to be turned on.